With `profile` set in a `provider "anthropic"` block, a Terraform configuration always uses that one named profile for the Claude API. Every other credential in the environment is ignored by that block, including an exported `ANTHROPIC_API_KEY` or `ANTHROPIC_AUTH_TOKEN` that would otherwise win. This aliased block of the Anthropic Terraform provider is pinned to a profile named `admin`:

```hcl
provider "anthropic" {
  alias           = "admin"
  organization_id = var.organization_id
  profile         = "admin"
}
```